`mcp_tool_listing` blocks, which lead a response when the API has fetched an MCP server's tool list, are meant to be replayed. Send the assistant message back as it came, with these blocks included, and keep the `mcp-client-2026-09-15` beta header on every request that carries one. Later requests then reuse the list instead of asking the server again. The beta runs on the Claude API and Claude Models on Google Cloud (Anthropic managed).